For Claude to read a workbook's formulas and trace its cell references directly, it needs the spreadsheet file itself, for example an XLSX file. There are two ways to provide it in a Claude chat. One is to drag the spreadsheet and any extra data files into the chat box area and drop them there. The other is to browse for the files by clicking the (+) button in the chat bar.